# Claude Models on Google Cloud (Anthropic managed): what it is and what Claude Code needs

Claude Models on Google Cloud (Anthropic managed) is the Claude API as Anthropic runs it, reached through a customer's own Google Cloud project. Google Cloud supplies the credentials, IAM controls who has access, and billing goes through Marketplace. Claude Code connects once the user has signed in to Google Cloud and set three environment variables. The **Code** tab of the Claude Desktop app can use the offering too, but it has its own Claude Desktop setup.

A second Google Cloud offering is easy to confuse with this one. Google Cloud's Agent Platform, formerly Vertex AI, also serves Claude, and Google manages it. Agent Platform customers follow a different Claude Code setup, so the first step is to establish which of the two offerings the project uses.

For the Anthropic-managed offering, Claude Code has these prerequisites:

- Claude Code v2.1.307 or later.
- A Google Cloud project where the account setup is complete.
- The project ID and the workspace ID. The workspace ID begins with `wrkspc_`.
- The `roles/claude.user` IAM role on that project.
- The gcloud CLI, but only for people who sign in with a Google account. A service account key file works without it.

The role requirement applies per identity. Every Google account and every service account that runs Claude Code needs `roles/claude.user` on the project. A team of four developers plus one service account for automation therefore has five identities that must hold the role.